**54/54 tests passing after the backend verification fix**

Fifty-four of 54 tests passed once the agent had a way to verify backend work without screenshots. Thirty-eight were frontend tests, 7 were infrastructure, 6 were backend and 3 were shared. Playwright variants accounted for 36 of them, and the remaining 18 relied on backend-verify.cjs, the shell-command verification script added by the fix. The agent built in the correct order of shared, infra, backend and frontend. These figures are the result that CLAUDE.md records for issue #22 in riv2025-long-horizon-coding-agent-demo, Anthropic's archived repository from the AWS re:Invent 2025 demo.